`server-side-fallback-2026-07-01`, a Claude API beta for retrying refused requests, treats `null` on a `fallbacks` entry as an instruction to unset a value. That creates a trap for client libraries that serialize unset fields as `null`. Such a library clears the request's `thinking`, `speed`, effort and task budget on every entry, and each fallback model runs with its defaults. The SDK is unaffected, because it leaves unset fields out.